**Q: I came across something called tres-recon-gaps on GitHub. What is it, and what do I need in order to use it?**

tres-recon-gaps is one of the skills in the TRES Finance plugin, which its README describes as the official TRES Finance plugin for Claude Code. The plugin covers blockchain accounting workflows, ledger management and transaction analysis, and it is published in the anthropics/claude-plugins-community repository on GitHub.

This particular skill handles reconciliation gaps, meaning differences between the balance the ledger calculates and the on-chain balance. It queries those gaps, displays them and resolves them. Its stated compatibility requirement is the TRES Finance MCP connector, which is where the gap data comes from, so that connector has to be in place for the skill to work.